**Q: I added someone in our identity provider 20 minutes ago and they still aren't in our Claude Enterprise org. Isn't SCIM supposed to be instant?**

It isn't instant. With SCIM provisioning, a Claude Enterprise organization receives changes automatically whenever your identity provider (IdP) pushes member or group adds, removes or edits to WorkOS, the integration that connects the two. Your organization polls WorkOS for update events every minute and processes them in a queue.

That method is eventually consistent. Automatic syncs typically complete within minutes, but they can take several hours during periods of high system traffic, so a 20-minute delay can be normal. You can also run a manual sync on demand with the "Sync" button under User provisioning at Organization settings > Organization and access.